**What remains in an EFS bucket after you stop using it**

Transcripts, Safety Cases and Sealed Safety Data all stay in a customer-owned Amazon S3 bucket after you stop using it with Enterprise Frontier Safeguards (EFS, in beta), but they leave in different ways. Transcripts and Safety Cases already in the bucket remain until the bucket's lifecycle rules expire them. Sealed Safety Data, once you've removed Anthropic's access to the bucket, remains until you delete it.